**A teammate says Claude stopped working for him after he reached his limit on our Enterprise plan. Is something down, and will his requests run once it comes back?**

Nothing is down. When a Claude Enterprise member hits their spend cap, their usage is paused, and a pause is not an outage. His work is also not waiting in line, because nothing is queued to run later. He can't use Claude beyond the cap until one of two things happens: his limit resets with the new month, or a request for more is approved and lifts the limit. If he can't wait for the monthly reset, an approved request is the way to resume.